A recipe-planning app estimates the cost of each meal plan by adding all tokens and multiplying by one price, and the estimate never matches the bill. The Claude API returns five token counts in each response's `usage`, and each has its own rate:

| Count | Rate |
| --- | --- |
| Uncached input | The input price |
| 5-minute cache writes | 1.25x the input price |
| 1-hour cache writes | 2x the input price |
| Cache reads | The model's own cache-read price |
| Output | The output price |

Cache writes and reads come from prompt caching, which reuses repeated context across requests. The cache-read multiplier differs by model; on Claude Opus 5.5 it is 0.05x the input price. Because one meal plan takes several requests, the developer prices each request this way and sums them to get the task's cost. The Usage and Cost Analytics API reports the aggregate.